**I'm scripting a rollback: look up which plugin version is live, then switch members to the previous one. I'd assume write access implies read access, like on most APIs I've used?**

That assumption fails here. In the Claude Enterprise Plugins API, `write:plugins` grants no reads. It covers the `POST` and `DELETE` endpoints: creating a plugin, creating a version, changing the served version (the one members receive), deleting a plugin, setting and removing installation settings, and setting a marketplace's default. It also allows marketplace validation.

Your script makes both kinds of call. The lookup, `GET /v1/organizations/plugins/{plugin_id}`, is a read, and the switch, `POST /v1/organizations/plugins/{plugin_id}`, is a write. Have your primary owner create the Enterprise Admin API key with both `read:plugins` and `write:plugins`. A pipeline that uploads a plugin and reads it back needs the same pair.